**When running totals start over in an Agent SDK streaming call**

A result message that arrives partway through a multi-turn `query()` call with a new `session_id` and totals that have started over is what a reset looks like in the Claude Agent SDK's streaming input mode. That result counts just the work done since the reset, and the results after it build on the same starting point. Only three commands sent by the app cause this within a call: `/clear`, `/reset`, and `/new`. The cumulative fields, `total_cost_usd` and `modelUsage` in TypeScript or `model_usage` in Python, have no other reset trigger there.